**`BetaComputerHoldKeyInput` (Claude API, beta Messages)**

`BetaComputerHoldKeyInput` is the input object for `hold_key`, the action in the Claude API's beta computer toolset that holds a key down. It has two fields. `text` is a string giving the key or key-combination to hold. `duration` is a number giving how long to hold it, in seconds, with a maximum of 300. This input holds the Up key for ten seconds:

```json
{
  "text": "Up",
  "duration": 10
}
```